**I've been putting off cancelling my Claude Max plan because I assumed I'd lose it the second I click Cancel, and I still have two weeks paid for. Is that how it works?**

No, access doesn't stop at the click. Cancelling a Claude Pro or Max plan takes effect at the end of the current billing period, and you can keep using the paid plan until that period ends. With two weeks left, you would still have Max for those two weeks after cancelling.

Waiting too long carries a cost, though. To avoid being charged for the next billing period, you need to cancel at least 24 hours before your next billing date. The "Cancel" button is in the Cancellation section under Settings > Billing.